Audio, video, participants, recording, share and chat are examples of areas that the Electron wrapper of the Zoom Meeting SDK handles through one layer of its architecture. An Electron app that needs to work with recording or chat, for instance, would look to this layer. The Meeting SDK Electron architecture guide in the partner-built Zoom plugin calls it the feature controllers, and its list of areas is open-ended.